**Q: When I place a participant's video with the Zoom Apps SDK, am I limited to plain numbers for coordinates? And how do I decide what sits in front?**

Plain numbers are only one option. In `drawParticipant`, the `x`, `y`, `width` and `height` fields are PixelValues, a type that can be written as `"Npx"`, as `"N%"` or as a number. For `width` and `height`, the aspect ratio is maintained. Stacking order comes from `zIndex`: a higher value is drawn on top. The Zoom plugin's immersive-mode guide in Anthropic's knowledge-work-plugins repository uses numbers in its example:

```javascript
await zoomSdk.drawParticipant({
  participantUUID: 'uuid-string',
  x: 0,
  y: 0,
  width: 640,
  height: 480,
  zIndex: 1,
  cutout: 'person'
});
```